An airline runs crew-briefing tools across three setups and wants one table showing which admin actions start a permanent record of Anthropic staff touching its data. The feature in question is Access Transparency, which records Anthropic personnel access to the data it covers. Once on, it can't be turned off. It turns on one workspace at a time, and the triggers depend on the platform:

| Platform | Workspace actions that turn it on |
| --- | --- |
| Claude Platform, or Claude Models on Google Cloud (Anthropic managed) | Turning on Enterprise Frontier Safeguards (EFS, in beta), attaching a customer-managed key, or turning off Anthropic Human Review |
| Claude Platform on AWS | Turning on EFS or attaching a customer-managed key |

For a company that offers EFS to its customers, different Access Transparency rules apply, but only in the organization carrying the customers' traffic. The Anthropic account team can say which organizations and workspaces already have it.